An executor model may ask its advisor model for guidance any number of times per turn unless you restrict it, since the Claude Messages API's beta advisor tool is unlimited by default. A limit does not halt the work: calls beyond it come back as the error below, and the executor keeps generating without more guidance. The integer that sets this per-turn ceiling on the tool definition is `max_uses`.

```json
{
  "type": "advisor_tool_result",
  "tool_use_id": "srvtoolu_abc123",
  "content": {
    "type": "advisor_tool_result_error",
    "error_code": "max_uses_exceeded"
  }
}
```